Claude Haiku 4.5 and Claude Haiku 5.5 differ in how they treat thinking blocks that are sent back to the API. By default, Claude Haiku 4.5 keeps only the thinking of the turn in progress, while Claude Haiku 5.5 keeps thinking from all earlier turns. Four more models share the Claude Haiku 4.5 default on platforms that still serve them: Claude Sonnet 4.5, Claude Opus 4.1, Claude Opus 4 and Claude Sonnet 4.